**The Claude API key in a cloud-platform self-hosting setup**

A Claude API key is what you use from your own machine to create sessions and read queue stats when you run Claude Managed Agents (beta) self-hosted sandboxes on the Claude API. It is replaced when you use Managed Agents through Claude Platform on AWS or Claude Models on Google Cloud (Anthropic managed). There, the calls that you make from your own machine authenticate with the cloud platform's credentials, as the worker does.